Student-facing skills in a law school clinic need pointers to rules and forms particular to their practice area when they draft or advise, such as "Housing Court standing order on summary process answers" or "USCIS filing address for the local field office". The state and primary court are recorded earlier, at cold-start (the setup interview), under `## Jurisdiction` in `CLAUDE.md`. Gathering a short list of the more specific pointers from the supervising attorney is the job of the local rules step in `build-guide`, a skill of the legal-clinic plugin in anthropics/claude-for-legal.